An `otlp_resource_attributes` value, which labels the OpenTelemetry spans and log records that Claude for M365 sends to your collector, is encoded differently depending on the channel. In the manifest URL, percent-encode every space, `&`, `#`, `+`, or `%` in a value:

```text
otlp_resource_attributes=team.name=data%20platform
```

A bootstrap response or an ID token claim needs no such encoding. There the add-in takes each value as written and performs no percent-decoding. A value like this one, which names a team, goes after `#` in the URL.